**Is there a record when a scheduled deployment fires but no session starts?**

*I figured I could audit my Claude Managed Agents cron job by listing sessions. Then I wondered: if a firing fails, is there any trace of it?*

There is, and deployment runs are the place to look. In Claude Managed Agents (beta), every attempt to trigger a deployment writes a `deployment_run` record, whether the cron schedule caused the attempt or someone started it manually. These records have IDs beginning with `drun_`.

A record holds one of two outcomes. If the attempt created a session, the record carries that `session_id`. If it failed, the record carries an `error.type` in its place. Read the records through the `/v1/deployment_runs` endpoints.